Matching eight hex digits is not enough to identify a checkpoint signing key of the beta Access Transparency log, because that short key hash is only a selector and not an identity. Compare the whole value instead. If the SHA-256 of a key's DER `SubjectPublicKeyInfo` equals `acf4766bb0f726acbfadbd97c1234eaafdc2ff8442dbc7e56f4b8ac8528d336a`, it is Anthropic's ML-DSA-65 key. If it equals `1dff5fe420d49743fe444a04fc17f818eea856699dec2ebbc24df15602c74a58`, it is the ECDSA P-256 key. These full values are the published SHA-256 fingerprints.